**Team style guide: writing tool runner tools in TypeScript**

These rules cover code that uses the beta tool runner in Anthropic's TypeScript SDK, which executes tools automatically when Claude requests them.

**Rule 1: Default to `betaZodTool()`.** It is the recommended helper, and it combines type safety with Zod validation. Import it from `@anthropic-ai/sdk/helpers/beta/zod` and keep Zod at 3.25.0 or a later version.

**Rule 2: State constraints in the Zod chain.** A parameter's permitted values, default and description sit together inside `z.object({...})`.

**Rule 3: Encode structured results as strings.** Wrap objects in `JSON.stringify(...)` and numbers in `String(...)`. A returned string is delivered as one text content block.

**Rule 4: Filter the final message by block type.** Awaiting the runner produces the final message. Print `block.text` only for blocks where `block.type === "text"`.

The sample follows all four rules:

```typescript
import Anthropic from "@anthropic-ai/sdk";
import { betaZodTool } from "@anthropic-ai/sdk/helpers/beta/zod";
import { z } from "zod";

const client = new Anthropic();

const ovenTool = betaZodTool({
  name: "get_oven_temperature",
  description: "Get the baking temperature for a dish",
  inputSchema: z.object({
    dish: z.string().describe("Name of the dish"),
    unit: z.enum(["celsius", "fahrenheit"]).default("fahrenheit").describe("Temperature unit")
  }),
  run: async (input) => {
    return String(input.unit === "celsius" ? 180 : 356);
  }
});

const finalMessage = await client.beta.messages.toolRunner({
  model: "claude-opus-5-6",
  max_tokens: 1024,
  tools: [ovenTool],
  messages: [{ role: "user", content: "How hot should the oven be for banana bread?" }]
});

for (const block of finalMessage.content) {
  if (block.type === "text") {
    console.log(block.text);
  }
}
```

Here `unit` permits two values and falls back to `"fahrenheit"`, and the numeric temperature leaves `run` as a string.